YUV420, also called I420, is the format of raw video frames from the Zoom Windows Meeting SDK, according to the Zoom plugin's troubleshooting guide; the frames are not RGB. A frame has three planes. The Y plane takes `width * height` bytes, while the U plane and the V plane each take `(width/2) * (height/2)` bytes. The buffer therefore measures `width * height * 1.5` bytes, not `width * height * 3`. The guide's checklist for corrupted video also includes handling rotation correctly at 0°, 90°, 180° and 270°.